**Replacing improvised habits with a framework**

Over several months of using Claude, a freelance translator named Henrik has collected his own rules on sticky notes around his monitor. They came from trial and error, and he suspects they have gaps. He would like a structured way to think about working with AI well and responsibly.

AI Fluency: Framework and foundations, on Claude Academy, is the match. It teaches how to collaborate with AI effectively, efficiently, ethically, and safely, so its aims include ethics and safety alongside getting good results without wasted effort. It does this through the 4D framework, whose name comes from its four parts: Delegation, Description, Discernment, and Diligence.

Henrik can find it in the "Claude for personal use" collection under the heading "Build your AI fluency," at https://academy.claude.com/collections/claude-for-you.